**The Needs input state**

Needs input is the yellow state in Claude Code's agent view, the research-preview list of background sessions opened by `claude agents`. It means Claude cannot continue without something only you can supply. That can be an answer to a question, a permission decision, a sandbox prompt asking to allow a network host, or an MCP server's request for input. An unattended session is also held in Needs input when it hits a command that requires an attached terminal, such as `/install-github-app` or the `/mcp` settings list.